The project delete and the file delete are the two Claude Compliance API calls that an organization's compliance settings can refuse:

```text
DELETE /v1/compliance/apps/projects/{project_id}
DELETE /v1/compliance/apps/chats/files/{claude_file_id}
```

The first is affected when it targets a project in the new projects experience, and the second when it targets one of that project's files. The refusal is a 403 of type `permission_error` that comes from the settings, not from the scopes (permissions) the key carries.